**Does the Claude Cookbooks repo have a built-in way to get a new notebook listed in its registry?**

It does. The anthropics/claude-cookbooks repository includes a slash command defined in the file `.claude/commands/add-registry.md`. A slash command here is a Markdown file of instructions for Claude, and this one carries the description "Add a new notebook to registry.yaml". Its opening instruction tells Claude to add a new entry to `registry.yaml` for whichever notebook is specified in the prompt. You name the notebook, and the command directs Claude to work out the entry for that notebook, show it to you, and write it into `registry.yaml` once you approve.